`organization_id` is an optional query parameter of List Connector RBAC Roles in the Claude Connectors API (beta, Claude Enterprise only). It serves a `read:compliance_org_data` or `read:org_audit` key created for all of a parent organization's linked organizations, letting that key read a child organization instead of the one the key was created in. The value is the child's UUID or its `org_`-prefixed ID. Any other key may pass only its own organization's ID, and a key with no organization of its own must always send the parameter.